**A pull request larger than the bug it fixes**

One small bug was assigned, yet the agent rewrote an entire file, patched unrelated code, and committed additional test files. With Claude Fable 5.1, the answers are targeted edits and limiting changes and tests to the task's scope. Other symptoms have their own patterns: single calls per turn call for batching independent tool calls, and stopping early or seeking approval already given calls for finishing the whole task. An idle lead agent should keep working while subagents run, and missed detail in charts or dense images calls for tools that crop and zoom.